Working code that sends requests to `claude-fable-5` on the Claude API can keep doing so, since Claude Fable 5 remains available. Its maintainers should still know that they are on a legacy model and that Anthropic suggests considering a move. When they ask which model that move should target, the answer is the one that holds the position of current Fable model: Claude Fable 5.2.